**Host setup before starting the worker**

*What do I have to create on a Linux box before a self-hosted Claude Managed Agents worker can use memory stores?*

Just the parent directory, `/mnt/memory`, writable by whichever user account runs the worker. Do it before the worker starts:

```bash
sudo mkdir -p /mnt/memory && sudo chown "$USER" /mnt/memory
```

Here `$USER` is your own username, so the command as written fits when the worker runs as you. The worker places each attached memory store in a subdirectory of that path. This command is for hosts other than macOS. A Mac has a read-only root volume and needs a different procedure based on `/etc/synthetic.conf`. Memory stores in self-hosted sandboxes are in beta.